# Decision guide: credentials for a Microsoft Foundry gateway in Claude Code

An LLM gateway is the proxy that your organization places between Claude Code and the model provider. Use this guide to choose variables when that gateway leads to Microsoft Foundry.

**Do you need a provider route at all?** Only if your gateway team named a provider: Microsoft Foundry, Amazon Bedrock, Google Cloud's Agent Platform or the Claude Platform on AWS. If your verification request to the gateway came back with JSON, no provider route is required. When the team did name Foundry, `ANTHROPIC_FOUNDRY_BASE_URL` replaces `ANTHROPIC_BASE_URL`, and `CLAUDE_CODE_USE_FOUNDRY=1` accompanies it.

**How does the gateway authenticate requests?**

| The gateway | Set | What Claude Code does |
| :- | :- | :- |
| Takes a key | `ANTHROPIC_FOUNDRY_API_KEY` | Sends it as `x-api-key` |
| Expects a bearer token | `ANTHROPIC_FOUNDRY_AUTH_TOKEN` | Sends it as `Authorization: Bearer` |
| Injects its own `Authorization` header | `CLAUDE_CODE_SKIP_FOUNDRY_AUTH=1` | Sends no Azure credential |

The first row is the standard case, shown here in PowerShell:

```powershell
$env:ANTHROPIC_FOUNDRY_BASE_URL = "https://llm-gateway.example.com/foundry"
$env:ANTHROPIC_FOUNDRY_API_KEY = "sk-gateway-key"
$env:CLAUDE_CODE_USE_FOUNDRY = "1"
```

For the second row, remember the precedence rule: with both credential variables defined, `ANTHROPIC_FOUNDRY_AUTH_TOKEN` wins over `ANTHROPIC_FOUNDRY_API_KEY`.

The third row carries a condition. Both `ANTHROPIC_FOUNDRY_API_KEY` and `ANTHROPIC_FOUNDRY_AUTH_TOKEN` should be left unset. Claude Code then keeps the `Authorization` header that you supply yourself, for instance through `ANTHROPIC_CUSTOM_HEADERS`. This is also the only Foundry configuration for which `/status` shows an auth skipped row.